**Is the ZDR eligibility list a one-time download?**

*I'd assumed the file we matched our customers against stays fixed, so I hardcoded its ID.*

It changes. Anthropic can add companies to its zero data retention (ZDR) eligibility list or take them off, and every such change produces a new version with its own `elst_` ID. To spot one, repeat the first request you make when downloading the list through the Claude API, then compare the ID against the one you have stored. A different ID means there's a newer version: download that file and use it for any end customers whose user profiles you haven't marked as eligible yet. A hardcoded ID is also fragile because versions can be retired, and marking with a retired ID returns a `400` error.